**Is the built-in toolset all or nothing? I want an allowlist of tools rather than everything switched on.**

You can opt in tool by tool. In Claude Managed Agents, a bare `{ "type": "agent_toolset_20260401" }` enables all eight built-in tools. To enable only specific ones, turn the default off with `"enabled": false` in `default_config`, then list each tool you want in `configs` with `"enabled": true`. This entry in the `tools` array enables only `bash` and `read`:

```json
{
  "tools": [
    {
      "type": "agent_toolset_20260401",
      "default_config": { "enabled": false, "permission_policy": { "type": "auto" } },
      "configs": [
        { "name": "bash", "enabled": true },
        { "name": "read", "enabled": true }
      ]
    }
  ]
}
```

The `default_config` also sets the `auto` permission policy, under which the server evaluates each call. Calls that it determines to be safe run before any person sees them.